# How to turn on the Claude Desktop on 3P status line on a macOS or Linux test device

The status line in Claude Desktop on third-party (3P) shows one line of output from a program that you install. These steps assume that you have such a program saved as `status-line` and that it reads a file named `budget.txt`.

**1. Confirm the version.** The device needs Claude Desktop 4.4212.0 or later. Nothing shows by default, because the feature is off until `sessionStatusLine` is set.

**2. Install the program where users can't change it.** On macOS and Linux, Claude Desktop runs the file only if root owns it and every folder above it, neither group nor others can write to them, and the path is outside `/home`, `/net`, and `/Volumes`. These commands copy the program to `/opt/example/bin` and set ownership and modes:

```bash
sudo mkdir -p /opt/example/bin
sudo cp status-line /opt/example/bin/status-line
echo "410 500" | sudo tee /opt/example/budget.txt
sudo chown -R 0:0 /opt/example
sudo chmod 755 /opt/example /opt/example/bin /opt/example/bin/status-line
sudo chmod 644 /opt/example/budget.txt
```

**3. Point the key at the program.** The `command` field holds the full path and nothing more. Arguments and shell syntax don't belong in it.

```json
{ "sessionStatusLine": { "command": "/opt/example/bin/status-line" } }
```

Add this key to the configuration source that already holds your other keys.

**4. Restart and look.** Quit Claude Desktop and open it again. Then either open a session that already exists, or start a new session and send a message. The text appears above the message box.